A same-name `tool_addition` is how the Claude API beta `inline-tools-2026-09-15` redefines a tool. The block, appended in a `role: "system"` message, carries the full new definition, and that definition replaces the existing tool from the message onward. The name stays tied to its type of tool: reusing it for a different type returns a 400. This block gives an existing `search_orders` tool a new `status` property:

```json
{
  "type": "tool_addition",
  "tool": {
    "type": "tool_definition",
    "definition": {
      "name": "search_orders",
      "description": "Search orders by customer and status.",
      "input_schema": {
        "type": "object",
        "properties": {
          "customer": {"type": "string"},
          "status": {"type": "string"}
        }
      }
    }
  }
}
```